**`--json [path]` in `claude plugin eval`**

`--json` makes Claude Code's `claude plugin eval` command (v2.1.269 or later) emit its result document. With no path it prints to stdout; with a path ending in `.json` it writes to that file. The option also makes the run quiet, with no progress lines and no summary table. To find out why a case scored low, rerun it locally without `--json` so the per-run progress and grader lines print. Put the target before the option, since `--json` reads a following target as its path.